**Q: My draft outline has bracketed tags scattered through it. What do they mean?**

The `/deposition-prep` skill in the litigation-legal plugin (Anthropic's claude-for-legal repository) uses three inline markers while a deposition outline is built and reviewed:

- `[VERIFY: factual assertion]` flags any fact not confirmed against the record.
- `[UNCERTAIN: legal proposition]` flags any legal point, such as a rule, a deadline or a scope-of-questioning limit, not confirmed against current authority.
- `[CITE NEEDED: specific cite]` flags a record or authority cite that is still pending.

So `VERIFY` concerns facts, `UNCERTAIN` concerns law, and `CITE NEEDED` marks a citation not yet supplied. The outline template lists all three under "Marker discipline."